**Q: Which number tells me that a worker is really attached to my self-hosted Managed Agents environment before I send it sessions?**

Read `workers_polling` from the environment's work stats. It should be at least 1, and a value stuck at 0 calls for troubleshooting. For Claude Managed Agents (beta) on the Claude API, in Python:

```python
client = anthropic.Anthropic()

stats = client.beta.environments.work.stats(environment_id)
print(f"workers_polling={stats.workers_polling}")
```

Run this on your own machine with `ANTHROPIC_API_KEY` set to your Claude API key. The environment key, which authenticates the worker to its queue, is not the credential for this call. The field name varies by SDK language: Java and PHP spell it `workersPolling`, and C# and Go spell it `WorkersPolling`.